Irrigation controllers in a commercial greenhouse write thousands of routine lines a day to a central server. When a grower asks what went wrong overnight, the whole log lands in Claude's context just to surface a handful of failures.

Programmatic tool calling solves this by letting Claude fetch the log from a script in a code execution container and trim it there, before anything reaches the context window. With `claude-opus-5-6`, the Python that Claude writes can keep only the lines containing "ERROR" and print their count plus the last 10:

```python
server_id = "srv-01"
log_text = await fetch_logs({"server_id": server_id})
errors = [line for line in log_text.splitlines() if "ERROR" in line]
print(f"Found {len(errors)} errors")
for error in errors[-10:]:
    print(error)
```

Claude then reasons over that short printout and spends far fewer tokens. To enable it, include the code execution tool (`code_execution_20260120` or later) and add that version to `allowed_callers` on `fetch_logs`.